Under the "your own certificates" approach to MCP tunnels in Claude Enterprise, adding the certificate authority (CA) is a job for a person with the Owner or Primary Owner role, who does it in claude.ai. Because that person handles the step, the tunnel stack can run without a setup token and without access to `api.anthropic.com`. One token remains a requirement: the stack still needs a connect token.